**Q: Our CA went onto the Claude Enterprise MCP tunnel months ago. For today's new server certificate, is it enough to run the OpenSSL checks against `ca.crt`?**

No. Those commands compare only local files, so they can't show whether the certificate authority (CA) is still active on the tunnel. Confirm that first. Print the SHA-256 fingerprint from the directory that holds `ca.crt`:

```bash
openssl x509 -in ca.crt -noout -fingerprint -sha256 | cut -d= -f2 | tr -d : | tr A-F a-f
```

Then have an Owner find that fingerprint under **Certificates** on the tunnel's page and confirm that the CA is active.

You can skip this lookup only when you added the CA earlier in the same task. A CA added months ago doesn't qualify.